**In reinforcement learning from human feedback, what form does the feedback take? A thumbs-up on one answer?**

It takes the form of a ranking. In RLHF (reinforcement learning from human feedback), one of the techniques that Claude has been trained with, a person looks at a set of example texts, at least two and possibly more, and puts them in order. The feedback therefore compares texts with each other. The reinforcement learning process then encourages the model to favor outputs that resemble the examples placed higher. Suppose three sample replies are ranked first, second and third: training nudges the model toward text that is similar to the better-placed replies. This is how a pretrained language model comes to behave consistently with human preferences.